To carry Claude's earlier reasoning into the next Claude API request, leave each thinking block in the assistant message where it originated. A bug that labels Claude's turn with the wrong role puts the block in a `user` message, where it isn't accepted. The block then has to be returned to its original assistant message. The symptom is status 400 with the text "thinking blocks may only be in `assistant` messages".